**Acceptance criteria: connector sign-up with Claude, success and failure paths**

Feature: new users sign up for our product while adding our connector in Claude, through signing in with Claude (beta; endpoints and parameters can change). "Claude's request" means the authorization request that Claude sends our authorization server. "Sign-in request" means ours to `auth.claude.com`.

**1. A new user succeeds on the test server.**
Given that the test server is connected as a custom connector and the request carries `idp_hint=claude`, the tester signs in with Claude and sees Claude's approval page. After approval come our sign-up steps, if any, and then our permission screen. Our privacy policy and terms must have appeared before the account was created. When the tester allows access, they return to Claude with the connector connected. The tester then removes the custom connector.

**2. The sign-in request fails once.**
Given a failure for any reason other than `access_denied`, the server keeps Claude's request and offers to try again.

**3. The sign-in request fails again.**
Given that the retry also fails, the server redirects to the `redirect_uri` from Claude's request with Claude's `state` and `error=server_error`.

**4. The callback's `state` is unknown.**
Given a `state` that matches neither a saved Claude request nor a flow that our product started, the server redirects to an error page on our own site. It doesn't use Claude's `redirect_uri`.

**5. The callback's `iss` is missing or wrong.**
The result is the same as criterion 4: our error page is the destination, and no redirect goes to Claude.